A standalone Claude Console organization is an organization that has no parent organization. It cannot create a Compliance Access Key, so Claude Compliance API fixes that call for one do not apply to it. It can still query the Activity Feed (`GET /v1/compliance/activities`) by using a Console Admin API key, provided that key was created while the Compliance API was enabled.